**Which MCP fields does the JSON Schema 2020-12 default actually cover? Only tool inputs?**

It covers more than tool inputs. SEP-1613, the Model Context Protocol (MCP) proposal created on 2025-10-06, applied the default in three places:

- The `tools/list` response, for both `inputSchema` and `outputSchema`.
- The elicitation `requestedSchema` field, which the proposal lists under the `prompts/elicit` request.
- Future MCP features that embed JSON Schema definitions.

In each of these, a schema without a `$schema` field must conform to JSON Schema 2020-12, and a schema may name another dialect (JSON Schema version) through `$schema`. The proposal is kept as a historical record that omits changes made after finalization, so rely on the current MCP specification and its changelog for authoritative requirements.